**How to check the disease and treatment content of a drafted Introduction**

A protocol writer reviewing output from the clinical-trial-protocol skill, which ships in Anthropic's healthcare plugin in the anthropics/healthcare repository, can compare the Introduction with what Step 2 (Clinical Protocol Foundation) instructs Claude to produce.

1. **Check the proportions.** The Introduction is Section 2 and targets roughly 400 lines. Background (2.2) takes the largest share at 250 lines, Risk/Benefit Assessment (2.3) takes 100, and Study Rationale (2.1) takes 50.

2. **Read the opening of the Study Rationale.** The clinical problem paragraph should give epidemiology, prevalence and incidence, name the standard of care, and state the efficacy gaps, safety issues or access problems that limit current treatments. The evidence gap paragraph should say what is unknown, which specific question this study answers, and why earlier work has not addressed it adequately.

3. **Turn to the Disease/Condition Overview in the Background.** It should define and classify the disease and explain its pathophysiology and natural history. Its epidemiology should include prevalence, incidence, demographics and risk factors. Disease burden should cover mortality, morbidity, quality-of-life impact and economic costs, and diagnosis should cover diagnostic criteria, staging systems and biomarkers.

4. **Finish with Current Standard of Care.** Look for the first-line drugs, devices or procedures in use, and for pivotal trial outcomes cited by NCT number, the trial's registry identifier. Statistics on response rates, survival and symptom improvement belong here. The limitations should address the share of patients who respond, safety and tolerability problems, practical barriers such as cost and access, and unmet needs in subgroups.

The skill's README says that professional consultation is required and that a generated protocol does not replace review by a biostatistician.